New text from your host application, a move to a different path, and an agent's write to the mounted store directory during a session all look alike in the history of a Claude Managed Agents memory store (public beta). The first two go through `memories.update`, separately or in one call. Each of these changes produces a memory version, an immutable snapshot, whose `operation` field reads `"modified"`. The Python call below is the content case:

```python
client.beta.memory_stores.memories.update(
    mem.id,
    memory_store_id=store.id,
    content="CORRECTED: Always use 2-space indentation.",
)
```